**What goes into one audit finding for a Claude API eval, and who decides whether it gets acted on?**

A useful finding has three parts: what you observed, why it might matter, and one concrete change. The eval's owner then decides whether to make that change.

Here is an example. "The train slice was picked from the lowest-scoring baseline cases. That might matter because such cases improve on a re-run by chance alone, which shows up as a healthy train gain with a flat held-out set. You might consider re-drawing the split at random, stratified by `tags[0]`." The first sentence is the observation, the second gives the reason, and the third proposes the change. The final call belongs to the owner, who usually has context that the auditor lacks.